**`--debug-file claude-debug.log` for failing searches**

The `--debug-file claude-debug.log` flag is how you capture ripgrep's error when Claude Code's Grep or Glob searches keep returning `The search failed, so this is not a "no matches" result`. From your shell, launch a session using the same flags as the one where searches failed, and add:

```text
--debug-file claude-debug.log
```

Send Claude the request that led to the failed search. Should the search fail again, open `claude-debug.log`, locate the line that contains `rg error (signal=`, and put that line into your bug report.